**Getting verifiable research output from an agent (Claude Agent SDK, Python)**

Findings from a research agent can be checked when they come with links to where the information was found. The place to require those links is the system prompt, which the Claude Agent SDK for Python accepts as the `system_prompt` option of `ClaudeAgentOptions`. Three rules make up the Claude Cookbook's version: source URLs are always included as citations, each citation is a markdown link of the form `[Source Title](URL)`, and all of them are grouped under a "Sources:" section at the end of the response. The cookbook stores this text in a variable named `RESEARCH_SYSTEM_PROMPT`.